**Supplying the proposal and current spend**

Judging a price change at renewal is easier when the present cost is known, so users facing a renewal should share what they currently pay. Pricing, terms and service level agreements (SLAs) can be pulled from a vendor's own documents, which is why uploading the proposal is worthwhile. Both pieces of advice appear in the tips for `/vendor-review`, part of the Operations plugin in Anthropic's GitHub repository anthropics/knowledge-work-plugins.